Two values connect a standard Anthropic SDK client to Claude on Amazon Bedrock's `bedrock-mantle` endpoint: the address `https://bedrock-mantle.{region}.api.aws/anthropic` and a bearer token (SigV4 signing is unavailable this way). Ruby's `Anthropic::Client` receives them as `base_url` and `api_key`, Rust's `Client::builder()` through `.base_url()` and `.api_key()`, and PHP's `Anthropic\Client` as `baseUrl` and `apiKey`. C# sets `BaseUrl` and `ApiKey` on `AnthropicClient`. Java chains `.baseUrl()` and `.apiKey()` on `AnthropicOkHttpClient.builder()`, while Go gives `option.WithBaseURL()` and `option.WithAPIKey()` to `anthropic.NewClient()`. TypeScript capitalizes URL fully, with `baseURL` beside `apiKey`.